`BetaTelemetryDestinationContentMode` is a type in the Claude API's beta Telemetry Destinations endpoints. It determines what is contained in the spans that the API exports to a telemetry destination, which is an OpenTelemetry destination registered for an organization. It has two values, and the OpenTelemetry export guide describes what the spans contain under each.

```
BetaTelemetryDestinationContentMode = "metadata_only" or "content"
```